The listener pattern of the email-agent demo in anthropics/claude-agent-sdk-demos, where TypeScript files respond to email events and can call Claude subagents, is credited with several benefits. It is flexible, because behavior changes without modifying the core system. It is powerful, giving full access to email operations plus AI reasoning. It is type-safe, since schema validation ensures correct AI outputs. It is also auditable, with all executions logged along with timing and results.